Tools for a Claude Managed Agents (beta) agent can be configured at two levels in Rust: toolset-wide defaults through `.default_config(...)`, and settings for one tool at a time through `.add_config(...)`. Both methods belong to the Anthropic Rust SDK type `BetaManagedAgentsAgentToolset20260401Params`, and the finished value reaches the agent through `.add_tool(toolset)`.

```rust
let toolset = BetaManagedAgentsAgentToolset20260401Params::new()
    .add_config(BetaManagedAgentsWebSearchToolConfigParams::new().enabled(false));
let params = AgentCreateParams::builder()
    .name("Coding Assistant")
    .model("claude-opus-5-6")
    .build()
    .add_tool(toolset);
```